"It only breaks on machines that have the key exported," reports a contributor to an open-source Go tool that writes changelogs with Claude. The tool's constructor collects the library's default settings, adds the user's token, and hands the whole list to the client.

In the Go SDK v2, which uses API version `2026-10-21`, `anthropic.NewClient` already applies `anthropic.DefaultClientOptions()`. Its result should not be passed in again, because the credential it finds in the environment then counts as one the code passed. Together with the token, that makes two credentials. Two are an error, and since `NewClient` returns no error, every request from the client fails.

Dropping the defaults from the argument list fixes it:

```go
client := anthropic.NewClient(option.WithAuthToken(token))
```

With that single option, the client uses the token and reads no credential from the environment.